**Q: I wrote one paging helper that sends `after_id` to every spend-limit endpoint on the Claude apps gateway. They all share a cursor, right?**

They don't. Each endpoint under `/v1/organizations` takes its own cursor, the value that marks where the next page begins:

- `/spend_limits` (configured caps) takes a cap's `spl_…` ID as either `after_id` or `before_id`. Results are ordered by creation.
- `/spend_limits/effective` (resolved caps and spend) takes the previous response's `next_page` token as `page`. The token is opaque, so pass it back unchanged.
- `/spend_limits/audit` (cap changes, newest first) takes the numeric `id` of the previous page's last event as `after_id`.

Your helper needs three cases. A fronting proxy or load balancer also logs `page=` tokens, which contain the last row's identifying values as base64url.